A team that works in Slack and wants Claude available there needs to know which product name to look for. The answer is Claude Tag, which is the way to bring Claude into Slack. If employees ask a Claude Enterprise administrator how to get Claude into the company's Slack, the administrator can point them to Claude Tag.